The claude-quickstarts self-hosted Docker sandbox demo, an Anthropic example that runs each managed-agent session in its own container, has four prerequisites: Docker, `jq`, the `ant` CLI at version 2.0 or later, and authentication. Authentication can be done in either of two ways, by running `ant auth login` once or by exporting `ANTHROPIC_API_KEY` in the shell. The CLI installs through Homebrew:

```sh
brew install anthropics/tap/ant
ant auth login
```